**Q: I'm new to administering this. If I set `disableBrowserExternalNavigation`, does it do anything in the desktop app's chat, or in Cowork sessions that can't see our device policy?**

Yes, in both. Setting `disableBrowserExternalNavigation` or `browserExternalPageTools` also restricts the built-in browser of the Claude desktop app. The restriction covers chat and all three kinds of Cowork session: local, full VM sandbox, and remote.

The Claude desktop app reads these two keys on its own, separately from Claude Code. It takes them from the admin console, or from the device's MDM policy or managed settings file. So although Claude Code has no device policy to read in a full VM sandbox or remote Cowork session, the browser restriction still applies.